`kms_arn` identifies the key when the Claude API endpoint `POST /v1/organizations/external_keys` registers an AWS KMS key as an external key config. It goes inside `provider_config` together with `type: "aws"`, both required, and holds the key's full ARN, at most 2048 characters long. Claude Platform on AWS adds two restrictions: alias ARNs are rejected, and your organization's own key has to be a single-Region key.

```json
"provider_config": {
  "kms_arn": "arn:aws:kms:us-east-1:111122223333:key/abcd1234-5678-90ab-cdef-000011112222",
  "type": "aws"
}
```